# FAQ: writing instructions for Claude Tag channels

These answers apply to the `instructions` setting of the Claude Tag API, which is in beta (header `experimental-claude-tag-2026-10-21`) and open only to Claude Enterprise organizations.

**What are instructions for?**
They are standing guidance that Claude reads in every session. On a channel's page in claude.ai, the setting is labeled **Channel instructions**.

**How long can the text be?**
Up to 8,192 characters. The count is taken after leading and trailing white space is trimmed, so padding at either end doesn't use up the limit.

**If my channel has instructions, do they replace the workspace's?**
No. Claude Tag settings exist at three levels, also called Claude Tag scopes: the channel, its workspace, and the organization's Slack defaults. For `instructions`, the text of every level is joined, broadest first, with a blank line between. If the Slack defaults say "Be brief." and the channel says "Link to the ticket.", with nothing stored on the workspace, this text applies:

```text
Be brief.

Link to the ticket.
```

When no level has any text, the value is `null`. A code channel or a channel shared across an Enterprise Grid can have one more level.

**Can I edit the organization-wide text through the API?**
No. An organization owner changes the Slack defaults in claude.ai, mostly on the **Slack** page.

**How do I remove a channel's own text?**
Send blank instructions or `null`; the API clears them in both cases. Text stored at broader levels still applies afterward.

**Is this the same as the Instructions field on a Bundle?**
No. A Bundle's instructions, shown as **Instructions** in claude.ai, are separate from the Claude Tag settings.